**Q: Am I right that `/deal-tracker` in Anthropic's Investment Banking Plugin runs on its own, while `/process-letter` needs a deal after it?**

Yes on both counts. The Investment Banking Plugin in the anthropics/financial-services repository lists the two commands like this:

```
/process-letter [deal]
/deal-tracker
```

`/process-letter [deal]` takes a deal as its argument and drafts bid instructions and process correspondence. `/deal-tracker` takes no argument and tracks live deals, milestones, and action items. Among the plugin's seven slash commands, `/deal-tracker` is the only one listed without a bracketed argument, since all the others take either a company or a deal.